Omar runs Claude Code on a laptop with permission prompts bypassed, and he has another session on a desktop at the office. He wants to be asked before the laptop's Claude sends anything to the session on that other computer.

The setting for this is `isolatePeerMachines`. When it is `true`, Claude Code requires explicit approval before Claude's `SendMessage` reaches one of Omar's sessions beyond the current machine. The prompt shows up even in `bypassPermissions` mode, so his usual way of working doesn't suppress it.

```json
{
  "isolatePeerMachines": true
}
```

By default the key is unset and cross-machine messages skip this approval, as they also do with `false`. The approval needs Claude Code v2.1.224 or later.